The Claude API, Anthropic's first-party interface, starts out global, and its data residency options are priced under their own rules. It should not be confused with the endpoint pricing of partner clouds. There, starting with the Claude 4.5 models (Claude Sonnet 4.5, Claude Haiku 4.5, and Claude Opus 4.5), regional and multi-region endpoints on Amazon Bedrock and Claude Models on Google Cloud (Google managed) include a 10 percent premium over global endpoints.